Claude Code with a Claude Console API key is available to members of a Claude Enterprise organization that has the HIPAA configuration applied, and these sessions run without that configuration. Coverage under the Business Associate Agreement (BAA) with Anthropic depends on the Claude Console organization. If it has zero data retention (ZDR) enabled, the session is covered through ZDR, not through the HIPAA configuration. If it doesn't have ZDR enabled, the session is not covered.